**Deleting a task and keeping its results**

*I'm finished with my competitor-tracking task in Claude and want to clear it out. I assume the old reports stick around since they're separate sessions?*

Don't count on that. You can delete a Claude scheduled task from the **Scheduled** page, which you open from the left sidebar, under **Explore**, or at claude.ai/scheduled-task. Deleting it may also remove the sessions it started, so save any results you want to keep first. Review the past runs on that page, save the reports you still need, and then delete the task. If you only want the runs to stop for now, the same page lets you pause the task and resume it later.